A midstream block on Claude Fable 5.2, Fable 5.1, or Fable 5 is one that happens after Claude has started responding. It is billed. The charge covers the input tokens and the tokens that were streamed before the block, at the rates of the model that produced them. For example, if Fable 5.1 streams part of a reply and its safeguards then stop it, the input and that partial reply are charged at Fable 5.1 rates.